Version 0.16.x of the Zoom Apps SDK package, `@zoom/appssdk`, is the baseline to keep in mind when comparing an installed SDK against the guidance in the Zoom plugin for Claude. Within that line, the latest version named is 0.16.26+. Both numbers come from the `zoom-apps-sdk` skill, part of the partner-built Zoom plugin in anthropics/knowledge-work-plugins, which also links a migration guide for version compatibility questions.